Claude for Excel runs on three kinds of Excel. The first is Excel on the web. The second is Excel on Windows with a Microsoft 365 subscription, build 16.0.13127.20296 or later. The third is Excel on Mac, version 16.46 or later, build 21011600 or later. The Mac option adds an operating system requirement of macOS 13.3 or later. On an earlier macOS version, use Excel on the web in a current browser.